**Q: I assumed I'd need one call to narrow Claude usage by model, another for tier, and then match them up by date. Is there a better way?**

A single request handles all of it. The Admin API's `usage_report/messages` endpoint accepts filters together with the time parameters, so date range, model and service tier can travel in the same query. The Claude Cookbook's usage and cost guide does this in Python for the last seven full days:

```python
from datetime import datetime, time, timedelta

midnight = datetime.combine(datetime.utcnow(), time.min)
params = {
    "starting_at": (midnight - timedelta(days=7)).strftime("%Y-%m-%dT%H:%M:%SZ"),
    "ending_at": midnight.strftime("%Y-%m-%dT%H:%M:%SZ"),
    "models[]": ["claude-sonnet-5-5"],
    "service_tiers[]": ["standard"],
    "bucket_width": "1d",
}
```

Both timestamps use the format `%Y-%m-%dT%H:%M:%SZ`. Since `bucket_width` is `"1d"`, each bucket (time slice) covers one day, and this 7-day range produced 7 buckets in the response's `data` list. The request requires an Admin API key (`sk-ant-admin...`).